**To A/B test wording, I'd like to swap a tool's description in `tools[]` on live conversations. Any risk with Claude Fable 5.2?**

Two things go wrong. The `tools` array sits at the very front of the prompt prefix, so editing an entry restarts the prompt cache. The edit also invalidates the thinking blocks from earlier turns, and sending those blocks back returns a 400 on every account on Claude Fable 5.2. Claude Opus 5.6, Claude Sonnet 5.6 and Claude Mythos 5.2 return the same 400, and other models that run the check may too. Assign each wording when a conversation starts and leave it fixed. If a running conversation must change, and your platform offers the `inline-tools-2026-09-15` beta, send a `tool_addition` block carrying a `tool_definition`, which leaves `tools[]` as first sent.